How many models can give guidance depends on which Claude model does the work. Claude Sonnet 4.6 can consult 17, Opus 4.6 can consult 16, and Sonnet 5 and Haiku 5.5 have 15 each. Opus 4.8 and Opus 4.7 have 13, Sonnet 5.5 has 11, and Sonnet 5.6 has 10. Nine are open to Opus 5, Opus 5.5, Opus 5.6, Mythos 5 and Fable 5. Mythos 5.1 and Fable 5.1 have four, and Mythos 5.2 and Fable 5.2 have two. These figures count the supported advisors for each executor (working model) in the Claude API's beta advisor tool.